**What should I return from a call to Claude's bash tool: stdout only, or errors too?**

*New to the Claude API. I also got an input of `{"restart": true}` and don't know what it wants.*

Return stdout and stderr combined. For the bash tool (`bash_20250124`), `tool_use.input` comes in two forms: `{"command": "<string>"}` or `{"restart": true}`. Test for `restart` first; when it is present, reset the shell session and return a confirmation string. Otherwise run `command`. In this Python sketch, the two helper functions are your own code:

```python
def handle_bash(tool_input):
    if tool_input.get("restart"):
        reset_session()
        return "Session restarted."
    stdout, stderr = run_isolated(tool_input["command"])
    return stdout + stderr
```

The `command` string is untrusted model output, so `run_isolated` should execute it in a container, a VM or a restricted user account.